**From English to `ant`: a translation drill for Claude Managed Agents**

Each item states an intention, then gives the matching command in `ant`, the Claude API's command-line tool. Session commands use the `beta:` prefix and assume that an agent and an environment already exist.

**"Open a session for this agent, in this environment, and call it Release notes."**

```bash
ant beta:sessions create \
  --agent agent_011CYm1BLqPXpQRk5khsSXrs \
  --environment-id env_01595EKxaaTTGwwY3kyXdtbs \
  --title "Release notes"
```

Three flags carry the three parts of the sentence. The response is JSON, and its `id` field, for example `session_01JZCh78XvmxJjiXVy3oSi7K`, identifies the new session. Keep it, since the `ant beta:sessions:events` commands ask for it through `--session-id`.

**"Ask the agent in that session about type safety."**

```bash
ant beta:sessions:events send \
  --session-id session_01JZCh78XvmxJjiXVy3oSi7K \
  --event '{type: user.message, content: [{type: text, text: "Summarize the benefits of type safety in one sentence."}]}'
```

The question is not passed as a bare string. It sits in a text block, the block sits in the `content` list, and the list belongs to an event whose type is `user.message`.

**"Pull the events for session `session_01...` and tell me where the agent got stuck."**

This one asks for interpretation as well as retrieval, and it can be given to Claude Code exactly as written. With `ant` installed and authenticated, Claude Code runs the commands itself, parses the structured output they return, and uses those results to answer. No custom integration code sits between Claude Code and the CLI. A bulk chore such as "Upload every PDF in `./reports` to the Files API and print the resulting IDs" works the same way.